Whether a family is suitable is a judgment that the AI in one child welfare product never makes, according to the CEO of the company that builds it. By her account, the AI records what families say accurately, puts it into the right form fields, and exists to support social workers rather than "to make decisions on their behalf." The CEO is Felicia Curcuru, quoted in Anthropic's customer case study, and the Claude-powered product comes from Binti.